**Q: What call does the TRES Finance plugin make to start data collection?**

The plugin's tres-data-collection-commit skill for Claude Code runs a GraphQL mutation named `triggerCommit` through the `execute` tool of the TRES MCP. That mutation starts a commit, the Tres Finance job that pulls on-chain data for wallets already onboarded to the org. It declares two variables, `$balancesOnly: Boolean` and `$internalAccountIds: [ID]`, and it requests three fields back: `status`, `message` and `commitId`.

```graphql
mutation TriggerCommit(
  $balancesOnly: Boolean
  $internalAccountIds: [ID]
) {
  triggerCommit(
    balancesOnly: $balancesOnly
    internalAccountIds: $internalAccountIds
  ) {
    status
    message
    commitId
  }
}
```